When several FP&A partners each own part of the forecast, leadership still wants a single consistent set of scenarios. Consistency comes from everyone using the same driver tree, the same sensitivities for each scenario and the same memo layout. Claude holds those standards in a skill you create from your own forecasting work, so the way to align the team is to share your /forecast-scenarios skill.